Every time someone at a regional bakery chain asks Claude for a presentation, they paste in the same note listing the brand's colors and typefaces. People forget the note, and the results look inconsistent. Lena, the brand manager, wants to state the look a single time.

The Design systems template for Claude artifacts is built for this. A template is a starting point that users pick when they create an artifact. This one captures colors, fonts, and components once, so that Claude applies them to new decks and designs.

On a Team or Enterprise plan, an Owner or Primary Owner makes it available by going to Organization settings > Artifacts and turning on Design systems under Templates. Lena then captures the chain's look there. Decks started from the Slides template can also be restyled with a design system.